**I've got an old GitHub token that can reach everything in my account. Quickest path is to reuse it for my Claude Managed Agents session. Any reason not to?**

Avoid that token. For Claude Managed Agents (beta), use a fine-grained personal access token that carries only the minimum permissions the job requires, and stay away from tokens with broad access to your GitHub account.

Work out the minimum from what the agent will do. Cloning private repositories and creating pull requests need `repo`. Reading or creating issues needs `repo` for private repositories, or `public_repo`. Supply the narrow token as `authorization_token` on the session's `github_repository` resource, where it is used to clone the repository and push to it.